**No setup step before the first unaddressed upload**

Does an organization have to create a container before sending a plugin through the Claude Enterprise Plugins API? It does not. When a request to `POST /v1/organizations/plugins` leaves the marketplace (the container of plugins) unspecified, the plugin is placed in a default one, which is created the first time anything is uploaded to it. That default is organization-owned and upload-based, with the source `manual`. It is known as the organization's library marketplace.